Every protocol at one oncology company must follow a house layout, and the regulatory writer who owns it is tired of rearranging other people's drafts to match. She wants Claude's draft to arrive in the right structure.

The way to do that is to give Claude the template itself. When drafting a clinical trial protocol with Claude, the company's protocol template should be added as a Markdown (.md) file, alongside the internal documents and data on the drug. Her prompt then refers to it:

```
Follow our template and save the draft as a Word document.
```

The two formats differ: the template goes in as Markdown, while the draft is requested as a Word document. After she confirms the endpoint and sample size assumptions, Claude can write the protocol using that template.